Features shipped and tasks completed are outputs, and they are the wrong thing to put in a Key Result, the quantitative measure attached to an objective in the OKR framework. A Key Result should instead track an outcome, such as how users behave or what business results follow. The total should also stay small: two or three objectives, each with two to four Key Results, is enough. Both pieces of advice appear among the OKR best practices in the metrics-review skill of Anthropic's product-management plugin.